On a plan with included usage, some Claude Code requests are paid for with usage credits: those made after one of the plan's usage windows has run out, and those that only usage credits cover, for example a request to a model that bills to usage credits. If such a request arrives when the credits have already reached a spend limit, Claude Code blocks it with a message such as `You've hit your monthly spend limit`.